**Reference: the OpenRush tool list, sorted by verb**

The OpenRush plugin in the Claude marketplace handles search engine optimization and competitor analysis through 24 tools. Every tool name starts with a verb, which gives a convenient way to group them.

| Verb | Count | Tools |
|---|---|---|
| inspect | 7 | `inspect_ai_visibility`, `inspect_backlinks`, `inspect_domain`, `inspect_keyword`, `inspect_page`, `inspect_search_visibility`, `inspect_serp` |
| get | 4 | `get_ad_performance`, `get_monitor_history`, `get_search_performance`, `get_website_analytics` |
| list | 3 | `list_connections`, `list_monitors`, `list_websites` |
| compare | 2 | `compare_backlink_gap`, `compare_keyword_coverage` |
| discover | 2 | `discover_ai_citations`, `discover_competitors` |
| others | 6 | `audit_site`, `create_monitor`, `describe_capabilities`, `export_dataset`, `log_change`, `research_keywords` |

The inspect group is the largest, with seven tools. One of them, `inspect_serp`, uses the abbreviation for search engine results page.

Some subjects cut across the verbs. Monitors appear under three different verbs, in `create_monitor`, `list_monitors` and `get_monitor_history`. Backlinks, meaning links that point to a site from other sites, appear in `compare_backlink_gap` and `inspect_backlinks`. These two sit alongside `discover_competitors` and `compare_keyword_coverage` as the tools for competitors and backlinks. AI appears twice, once under discover and once under inspect.

Six verbs are used only once each: audit, create, describe, export, log and research. They make up the last row of the table.